**Thirty days: how long a Claude Code CI login can last**

Thirty days from the first sign-in is the ceiling on a Claude Code login used by a persistent CI machine to dispatch cloud sessions. Within that window nobody has to handle the short-lived claude.ai access token, because the CLI refreshes it without help. Automatic refresh doesn't lift the ceiling, which applies to the underlying refresh-token grant. To keep the machine signed in, a person returns to it ahead of the login's earliest end date and interactively repeats `claude auth login`.